**A price table that has to meet stated criteria**

A developer wants a Claude Managed Agents session to build one CSV file with a numeric `price` column per SKU. Because the result is a single artifact that can be checked, the requirement can be written as a rubric of gradeable criteria, and the platform's harness will keep revising and grading the file until those criteria pass. The kickoff event that delivers the rubric is `user.define_outcome`, the default for single-deliverable work. It takes the place of `user.message` at kickoff, since a session starts with one of the two and never both.